**Message Batch versus batch request: which one pauses**

A Message Batch on the Claude API never enters a paused state. Pausing belongs to the individual requests inside it, and it applies to requests that enable Resumable Messages, a beta feature that uses the `resumption-2026-10-08` header. Such a request can stop before Claude has finished its turn. After the batch ends, the developer can pick that turn up again by submitting it in a later batch.